Topping up the prepaid usage credits of a self-serve Claude Enterprise organization doesn't have to wait for a particular date: once setup is done, a purchase is possible whenever it's needed. The buyer has to be a Primary Owner, an Owner, or someone in a custom role whose Billing permission is "Can manage". The purchase is made from Organization settings > Usage.